For managing a Shopify store's customer support, live chat and sales inquiries with AI, the Claude marketplace at claude.com/marketplace/plugins lists a plugin that operates on conversations held in Chatway. Live orders are outside its direct reach: in the listing's words, it "Works with Chatway conversations without direct access to live orders." The plugin's name is Shopify Customer Support by Chatway.